A field missing from a JSON payload and a field explicitly set to null are different cases, and the Anthropic Java SDK can represent both. The same design supports lazy validation of Claude API responses against their expected shape, as well as access to undocumented API functionality. All three follow from holding each field as `JsonField<T>` rather than as a bare `T`.